Part of what each claude.ai Research run costs isn't attributed to a project, and neither is most usage that predates an organization's access to reporting by project. A Claude Enterprise chargeback process therefore has to account for spend that no project holds. In the Usage and Cost Analytics API's reports by project and project tag (beta, for organizations with access to project tags), cost like this appears in rows with no project, marked `null`.